**A brief `running` status does not mean the model was called**

You answer a Claude Managed Agents (beta) session with a confirmation or a tool result, see it switch to `running`, and then watch it stop at its spend cap. In sessions with async tools this sequence is possible with no model request in between. The earlier idle event that asked for your input carried `requires_action`, and the later one, marking the budget pause, carries `budget_reached`.